**Reading the ID prefixes in an EFS webhook example**

Three prefixes appear in the example webhook payload for Enterprise Frontier Safeguards (EFS) status changes on Claude Platform. `whe_` starts the top-level `id`, which sits beside `"type": "event"` and `created_at`. `org_` starts `data.organization_id`. `uprof_` shows up twice, since `data.user_profile_id` and `data.id` repeat one user profile ID. The inner `type` gives the event's name, `user_profile.program_status_updated`:

```json
{
  "type": "event",
  "id": "whe_8c1d3e7a2f9b4d6e0a5c7f1b3d9e2a4c",
  "created_at": "2026-11-20T17:02:41Z",
  "data": {
    "type": "user_profile.program_status_updated",
    "user_profile_id": "uprof_011CZkZCu8hGbp5mYRQgUmz9",
    "id": "uprof_011CZkZCu8hGbp5mYRQgUmz9",
    "organization_id": "org_011CZkZBj9RsYd3wNcHvKq6t"
  }
}
```